Paying only for the newly appended segment on repeat advisor calls is possible because the advisor model's prompt keeps the previous call's prompt as its prefix. One call writes a cache entry and the next call in the conversation reads it. You can confirm this in the response: the second and subsequent `advisor_message` iterations report `cache_read_input_tokens` above zero. The mechanism is advisor-side prompt caching, enabled by the `caching` field on the definition of the Claude API's beta advisor tool.